**How much failure detail a server may report**

Lena builds an MCP server that delivers monitoring alerts by webhook. To help subscribers debug, she wants to return the endpoint's full error response when a delivery fails.

The MCP Events extension (SEP-3415, 2026-10-05) forbids this. When set, `lastError` in the optional `deliveryStatus` object of an `events/subscribe` refresh MUST be a server-generated category: `connection_refused`, `timeout`, `tls_error`, `http_4xx`, `http_5xx` or `challenge_failed`. It MUST NOT include raw response bodies, headers or status lines from the endpoint. Otherwise it could serve as a response oracle, letting an attacker choose a URL and read its reply through her server.

Lena maps each failure to one category, which clients can use to diagnose connectivity or authentication problems. The same categories appear as `data.reason` on a `CallbackEndpointError` returned synchronously from `events/subscribe`.